An agent that has dynamic workflows switched on may still choose not to start a run for a given request, because in Claude Managed Agents (beta) the timing is the agent's decision. A workflow run is the background execution of a program that the agent writes to run many agents. To guide the choice, describe in the agent's system prompt when a run is appropriate. To narrow whom it calls, restrict it to agents that you list. Which approaches are available at all is set in the agent definition's `multiagent` block.